A research preview tunnel in claude.ai gets its MCP tunnel leak response from the banner or token on its page, and the **Beta** badge isn't the deciding factor. When the organization lacks access to MCP tunnels, the page shows a **Tunnel token** in place of a banner or **Beta token**. What you can do with that token picks the steps. If its value can be shown, use the "This is a beta tunnel" steps. If it can only be rotated, use the **Beta token** steps.